**Just checking: I don't need to put `managed-agents-2026-04-01` in `betas` myself when reading a vault credential in Terraform, do I?**

Correct. The `anthropic_beta_vault_credential` data source in the Anthropic Terraform provider (public beta) always sends `managed-agents-2026-04-01` in the `anthropic-beta` header. The values in the provider's own `betas` are sent as well.

The data source's `betas` argument is for extra header values on top of those two. It is a List of String, and it is the only optional argument the data source has. If you have no additional beta values to send, leave it out and set just the required `credential_id` and `vault_id`.